`/v1/organizations/analytics/projects` reports usage of the new projects experience in the Claude Enterprise Analytics API. Compared with the classic project usage endpoint, `/v1/organizations/analytics/apps/chat/projects`, its `project_id` values start with `chan_` instead of `claude_proj_`, and `distinct_session_count` replaces `distinct_conversation_count`. The query parameters are the same as on the classic endpoint, but the `project_id` filter takes `chan_` IDs only.